**Q: I exported `ANTHROPIC_BASE_URL` for our gateway and turned discovery on, but no gateway models show up in Claude Code's `/model` list. `CLAUDE_CODE_USE_BEDROCK=1` is still in my shell profile. Related?**

Yes, that variable is blocking it. Model discovery, the startup query that adds a gateway's models to the `/model` picker once `CLAUDE_CODE_ENABLE_GATEWAY_MODEL_DISCOVERY=1` is set, works only with gateways that speak the Anthropic Messages format. Claude Code skips it whenever any `CLAUDE_CODE_USE_*` provider variable is present, and having `ANTHROPIC_BASE_URL` set alongside it doesn't change that. Discovery also stays off if `ANTHROPIC_BASE_URL` is unset or points at `api.anthropic.com`. If your gateway exposes the Anthropic Messages format, remove the Bedrock variable and keep the base URL aimed at the gateway.